**Our code lives in GitLab, not GitHub. Am I right that Netlify Enterprise will still fit into our setup?**

That is right, according to the Claude Marketplace listing for Netlify Enterprise, which names both GitHub and GitLab among its integrations. The listing also says that the product integrates with major CMS (content management system), commerce and data platforms, and with the Netlify MCP server. The purpose that it gives for these connections is that Claude can build, deploy and manage sites inside a team's existing workflows. A team on GitLab is therefore covered by name under the listing's heading "Connect to the tools you already use".